**With `display` set to `"summarized"`, some thinking blocks are long and some are tiny. Does length tell me which questions were expensive?**

It doesn't. The setting `thinking={"type": "adaptive", "display": "summarized"}` on the Claude API gives thinking blocks readable text, but those summaries don't show what the thinking cost. Token counts do.

Measure by turn. When an agent calls tools, answering one question takes several requests, and each response has its own `usage`. Add `response.usage.output_tokens` from every request in the turn to one total. Add `response.usage.output_tokens_details.thinking_tokens`, when the details are present, to another. Comparing those two sums across questions shows which ones used the most output and how much of it went to thinking.